**I'm porting a Node tool to .NET. It calls Claude on Amazon Bedrock with a bearer token. How do the two clients line up?**

In Anthropic's TypeScript SDK, the token and region are constructor options:

```typescript
import AnthropicBedrock from "@anthropic-ai/bedrock-sdk";

const client = new AnthropicBedrock({ apiKey: "your-bearer-token", awsRegion: "us-west-2" });
const message = await client.messages.create({
  model: "us.anthropic.claude-opus-4-6-v1",
  max_tokens: 1024,
  messages: [{ role: "user", content: "Hello!" }]
});
```

The C# SDK puts both values in a credentials object:

```csharp
using Anthropic.Bedrock;
using Anthropic.Models.Messages;

var client = new AnthropicBedrockClient(
    new AnthropicBedrockApiTokenCredentials
    {
        BearerToken = "your-bearer-token",
        Region = "us-west-2",
    }
);
var response = await client.Messages.Create(new MessageCreateParams
{
    Model = "us.anthropic.claude-opus-4-6-v1",
    MaxTokens = 1024,
    Messages = [new() { Role = Role.User, Content = "Hello!" }],
});
```

So `apiKey` becomes `BearerToken` and `awsRegion` becomes `Region`. For Claude Opus 4.6 and other models numbered 4.6 or lower, both projects should stay on the last major SDK version before API version `2026-10-21`, which those models don't support on Bedrock.